**Whose name is on Claude Desktop's telemetry?**

Product analytics sent by Claude Desktop are tied to two things in an Enterprise Admin Console deployment: the organization and the signed-in user's Claude account. Crash reports are tied to the organization. An administrator doesn't have to set anything for this linking to happen, because the app performs the attribution automatically. Neither crash reports nor product analytics contain prompt or response content.